During code review at a payments startup, Noor flags a colleague's nightly job that collects Claude API token counts. It keeps asking for more data inside `while True`, and it overwrites its totals on every pass.

The job calls the Messages Usage API (`usage_report/messages`) of Anthropic's Admin API, which spreads results over pages using `has_more` and `next_page`. The Claude Cookbook's Python loop fixes both flaws. It caps the pages fetched with `max_pages = 10` to avoid infinite loops, and it creates the totals before the loop so they aggregate across all pages fetched. With `url`, `headers` and `params` (grouped by model) prepared:

```python
model_usage = {}
page_count = 0
max_pages = 10
next_page = None
while page_count < max_pages:
    current_params = params.copy()
    if next_page:
        current_params["page"] = next_page
    response = requests.get(url, headers=headers, params=current_params, timeout=30).json()
    page_count += 1
    for bucket in response.get("data", []):
        for result in bucket.get("results", []):
            model = result.get("model", "Unknown")
            model_usage[model] = model_usage.get(model, 0) + result.get("output_tokens", 0)
    next_page = response.get("next_page")
    if not response.get("has_more", False) or not next_page:
        break
```

This shortened version counts output tokens only. Pages beyond the tenth are not fetched.